**Why history isn't relabeled**

A university's Claude administrator runs a four-week trial of the merged chat and Cowork experience and then switches it off. Building a semester trend chart, he expects older activity to have been moved into the new category during the trial and moved out again afterward. Neither happened.

On Enterprise plans, data for the new unified Claude experience, reported as Chat and Cowork unified, starts the day a member first gets access. Anything that member did before then stays under Chat or Cowork. If the experience is later turned off, past unified usage keeps its Chat and Cowork unified label, and new usage goes back to Chat and Cowork.

His chart therefore has three stretches: Chat and Cowork before the trial, Chat and Cowork unified for participants during it, and Chat and Cowork again afterward.